**Q: Every request my app sends to the Claude API starts with the same long set of instructions. Do I just have to accept the cost and delay of repeating them?**

A: No. The Claude API has a feature for this case called prompt caching. It caches prompt context and reuses it on later requests, which gives you two benefits: cost savings and faster responses. A long block of instructions that stays the same from one call to the next is the kind of context you would want to reuse. For a worked example, open "Prompt caching through the Claude API" in the Claude Cookbook. Alex Albert wrote that recipe, it dates from August 2024, and it is filed under the Responses category.